User profile webhook events, part of the organization webhooks beta on the Claude API, are about enforcement actions. `user_profile.enforcement_action_opened` corresponds to Anthropic opening a restriction or ban on a user profile, and `user_profile.enforcement_action_resolved` corresponds to that action ending. Delivery of both isn't live, so Anthropic doesn't send them. You can still register an endpoint for them and build your handler from the event format.